**Asked by a backend engineer:** What exact rule tells me that an agent using dynamic workflows has finished a request?

**Answer:** In Claude Managed Agents (beta), a workflow run is one execution of a program that the agent writes to run many agents. The work is finished only when two checks both pass:

1. Every run that you saw announced by `workflow_run.created` has sent `workflow_run.status_ended`.
2. After that, a `session.status_idle` event arrives with `stop_reason` `end_turn`, and a request of your own, such as an interrupt, did not cause it.

The interrupt case has its own rule. Once you have interrupted the session, an idle counts only if it comes after your next `user.message` or `user.define_outcome`. An idle that arrives between the interrupt and that next event tells you nothing about completion.